App screens and websites that "reflect your taste, not generic AI slop" are the stated goal of one design plugin in the Claude marketplace. That phrase is the listing's own claim, and it covers both mobile and desktop app screens along with websites. The tool making it is Subframe, a visual design tool whose foundation is HTML and CSS.